**Using Microsoft Entra ID tokens with Claude in Foundry from Ruby**

An API key is not the only way to authenticate to Claude in Microsoft Foundry with the Anthropic Ruby SDK. You can supply a callable, such as a lambda, that returns a Microsoft Entra ID access token for the scope in `Anthropic::FoundryClient::ENTRA_ID_SCOPE`. Since each attempt and each retry invokes that callable, have it reuse a cached token until expiry is near. The `Anthropic::FoundryClient.new` argument that receives it is `azure_ad_token_provider`.

```ruby
# fetch_entra_id_token is your own method and should cache the token
token_provider = -> { fetch_entra_id_token(scope: Anthropic::FoundryClient::ENTRA_ID_SCOPE) }

anthropic = Anthropic::FoundryClient.new(
  resource: "example-resource",
  azure_ad_token_provider: token_provider
)
```